"Model, effort, and thinking" is a latency lever in the Claude Cookbook notebook "Latency Optimization on the Claude API". It covers speeding up output with fast mode, tuning effort per request or per turn, and choosing a different model and whether it thinks. Among the notebook's three models (Opus 5.5, Sonnet 5.5, Haiku 5.5), fast mode applies to Opus 5.5 only, uses a beta flag, and doubled every token rate as of October 16, 2026. The notebook's Python code builds the request parameters like this:

```python
kw = {"model": "claude-opus-5-5", "thinking": {"type": "adaptive", "display": "omitted"}, "output_config": {"effort": "medium"}}
kw |= {"speed": "fast", "betas": ["fast-mode-2026-02-01"]}
```